Surfers flood a wave-forecast app with questions on good mornings, and overnight the app queues long regional reports as batch requests. It runs on Claude Sonnet 5.5 and consults an advisor for tricky forecasts. The developer plans to flip everything to Claude Sonnet 5.6 at once.

Beyond the steps that every starting model shares, the checklist for leaving Claude Sonnet 5.5 adds three:

* Replace any advisor that Claude Sonnet 5.6 rejects, and expect its advice to arrive encrypted.
* Keep each batch request to 128,000 output tokens at most.
* On the Claude API, shift heavy traffic over gradually.

The third item rules out the one-shot switch for the morning rush. One more rule covers chats already in progress: when a migration step alters the system prompt or the tools, the change goes into new conversations.